**`subagents: {"type": "disabled"}` vs. disabling `subagents.inline_agents` in Claude Managed Agents: what's the difference?**

They differ in scope. Both settings apply to the `multiagent_20261001` type in Claude Managed Agents (beta), where `subagents` and its `inline_agents` start out enabled.

Setting `subagents.inline_agents` to `{"type": "disabled"}` is the narrow option. The coordinator stops delegating to agents it defines itself but keeps its roster, the set of agents you declared for it.

Setting `subagents: {"type": "disabled"}` is the broad option. It turns the roster off as well, so it's the wrong choice if you still want your own workers called.

With dynamic workflows on, the narrow option needs a companion step: disable `inline_agents` under `workflows` too, and list your workers in `workflows.predefined_agents`.